Claude Code had spread across most of Cyera's R&D organization before the cybersecurity company adopted Claude Cowork. The engineers driving that adoption began teaching go-to-market leaders to install it; a few took to it, but most stalled at the command line. Joe Tustin, Cyera's Principal Technologist, Applied AI, said of the non-technical staff he taught that "they were uncomfortable to run commands and connect to Snowflake through an API. These were all new things for them."